While Claude Code reads through a stack of large files for a data analyst, he watches the context meter above the prompt and sees it sit still. He suspects that it has frozen.

The meter is Token Weather, a Claude Code mod from the anthropics/claude-code-playground repository, and staying still during a turn is a listed limitation. The band, which is the one line that the mod draws above the prompt, updates once per turn, not during a turn.

The mod takes its readings on hooks, which are events in the session. Its `turn.complete` hook calls `$.session.usage()` after each main-loop turn, and subagent turns are skipped. The analyst only needs to let the turn finish. The band then shows the new percentage, the tokens used out of the window, and how much the last turn added.